Quality over efficiency was what decided the choice of AI model for one meeting intelligence company, which had compared several AI models along with open-source alternatives. Its co-founder Kevin Jacyna judged that Claude wrote in a way that felt more human and was more pleasant to read than the options tested. Anthropic's case study records this evaluation, and the company that picked Claude, and was integrating Claude Haiku 3.5 and Sonnet 4 when the study was written, is Circleback.